**`elbo_train` and `elbo_validation` in scVI's training history**

`model.history["elbo_train"]` and `model.history["elbo_validation"]` hold the ELBO values that an scVI model records for its training and validation data. The scRNA-seq integration reference in the scvi-tools skill of Anthropic's bio-research plugin plots both against epoch with matplotlib to monitor training. The resulting curves should show convergence without overfitting.

```python
import matplotlib.pyplot as plt

fig, ax = plt.subplots()
ax.plot(model.history["elbo_train"], label="Train")
ax.plot(model.history["elbo_validation"], label="Validation")
ax.set_xlabel("Epoch")
ax.set_ylabel("ELBO")
ax.legend()
```